Showing a Zoom Video SDK raw frame in real time means locating three values for every pixel in an I420 frame, where the Y plane is full resolution and the U and V planes are each (width/2) × (height/2). The Y value sits at the row times the width plus the column, while U and V use halved coordinates against a halved width. Every byte taken from the `char*` buffers gets an `unsigned char` cast. The function doing this in the partner-built Zoom plugin of anthropics/knowledge-work-plugins is `ConvertYUV420ToRGB`.

```cpp
int yIndex = y * width + x;
int uvIndex = (y / 2) * (width / 2) + (x / 2);
int U = (unsigned char)uBuffer[uvIndex];
```